A furniture retailer already reaches Claude through Microsoft Foundry and wants product descriptions in German, Hindi and Simplified Chinese. Its developer wonders whether leaving Foundry is the price of writing in those languages.

It is not. On Microsoft Foundry, multilingual support (Claude working in languages other than English) is available for all models through the Messages API, where it is always on. The same holds for Amazon Bedrock, Amazon Bedrock (bedrock-runtime), and Claude Models on Google Cloud (Google managed).

On these four platforms the Messages API is the only API listed for multilingual support. Managed Agents is listed alongside it on the Claude API, Claude Platform on AWS, and Claude Models on Google Cloud (Anthropic managed).

For product descriptions, the developer stays on Foundry, sends Messages API requests, and places the chosen language in the system prompt so that Claude does not have to infer it.